A grocery chain audits its stores from wide shelf photos and short aisle walkthrough clips. The developer has budget for infrastructure and wants the most careful reading Claude Fable 5.1 can give of crowded shelves with hundreds of small price tags.

The fullest arrangement for this has three ingredients. First, Claude Fable 5.1 runs as an agent. Second, the agent has access to a container that stores the raw photos or videos. Third, that container includes basic image-processing libraries such as PIL and OpenCV. On complex visual inputs, Claude Fable 5.1 performs best when it can repeatedly analyze, crop, and check by looking, and this setup delivers the whole of that benefit. A standalone cropping tool is the lighter alternative and also helps, but it is meant for cases where running a container is too much overhead, which is not this team's constraint.